**Q: Weird one: I implemented supersession in my MCP App, scrolled way up in a long Claude chat, and an old cart was clickable again. Bug?**

That's a known limit of the pattern. Supersession is an election in which copies of a widget compare server-minted keys over `BroadcastChannel` and the older ones disable themselves, and it covers only the copies that are currently loaded. Claude can unload a copy that is far out of view, and an unloaded copy takes no part in the election. An older copy can therefore become active again when the user scrolls back to it, so being superseded once is no guarantee that a widget stays disabled for the rest of the conversation.